**Q: What identifiers do I get from the Anthropic Terraform provider's Slack workspace data source when a Claude Tag setting traces back to a channel under some other workspace?**

That case corresponds to the `slack_grid_channel` level in the `sources` block of `anthropic_beta_claude_tag_slack_workspace`, the block that reports which settings level each value comes from. Under `sources.guest_policy` and `sources.instructions`, `slack_grid_channel` holds a read-only `slack` block with Slack's own identifiers for the channel under that other workspace.

The block has two strings. `channel_id` is Slack's identifier for the channel, starting with `C` or `G`, such as `C0456EFGH`. `workspace_id` is Slack's identifier for the workspace the channel is in, starting with `T`, such as `T0123ABCD`. For the guest policy, the channel's path is `sources.guest_policy.slack_grid_channel.slack.channel_id`.